**What does it mean to "publish" a Claude Code plugin?**

*I've got a working plugin on my laptop and people keep telling me to publish it. Publish it where? Is there one big store?*

Publishing a Claude Code plugin means listing it in a marketplace. A marketplace is a JSON catalog that lists plugins and says where to fetch each one. Once your plugin appears in such a catalog, other people can install it by name and receive the updates you release.

There isn't just one place to do this. You can run a marketplace of your own, or you can submit the plugin to Anthropic's directory. If you only want a few people to try it, you can skip publishing entirely and send them the plugin's directory or a `.zip` of it to load themselves.